Corporate linkage, ultimate beneficial owners, control and ownership, and counterparties are four subjects named in the tool list of a Dun & Bradstreet plugin for Claude. In that order, the tools are `RACorporateLinkageTool`, `RAUltimateBeneficialOwnerTool`, `RAControlAndOwnershipTool` and `RACounterpartiesTool`. They appear on the Claude marketplace page for D&B Risk Analytics.